A recipe site converts old blog posts into structured ingredient lists with a hosted agent. Its script stops reading events the moment the agent goes quiet, and some posts come back half converted. In those runs the agent had only paused because it needed something from the script.

Claude Managed Agents reports a pause with the event `session.status_idle`, which carries a `stop_reason` saying why the session (one run of the agent) stopped. Idle alone is not a signal to leave. The client's event loop should break in two cases:

- `session.status_terminated` arrives.
- `session.status_idle` arrives with any `stop_reason` other than `requires_action`.

An idle event with `requires_action` is the exception, and the loop keeps running. The second case includes `budget_reached`: the loop breaks on it, although that stop reason is not terminal and a budget change or removal resumes the session.